A medical monitor receives word that a participant at one clinic was hospitalized with a reaction that is absent from the Investigator's Brochure and the study's other reference documents. The investigator thinks the study drug probably caused it. Do the other clinics need to know?

This case meets all three parts of what Anthropic's clinical-trial-protocol skill calls a Suspected Unexpected Serious Adverse Reaction (SUSAR): it is serious, unexpected and related. In the skill's attribution scale, "related" means Possible, Probable or Definite.

SUSARs receive expedited reporting under subsection 8.3.6 of the protocol that the skill drafts. The sponsor reports them to the FDA within regulatory timeframes, and investigators at all sites are notified, so the other clinics do hear about it. An event that lacks any one of the three features does not fit the definition. The skill produces preliminary protocols only and offers no medical or regulatory advice.